To have Claude Code run `gh api` against a host that isn't github.com, such as `ghe.example.com`, get Claude to name that host explicitly with the `--hostname` flag. A working command looks like this:

```bash
gh api --hostname ghe.example.com repos/my-org/my-repo/pulls
```

Adding the flag resolves the Claude Code message `GH_HOST names a host other than github.com`. When the message reads `GH_REPO names a host other than github.com`, the flag alone isn't the whole fix, because Claude should also write actual names where the command has `{owner}` and `{repo}`.